Memory on Claude Team and Enterprise plans, the feature that carries context from chats into new conversations, is controlled first by owners, who decide whether it is available at all. The starting state for members then depends on the organization's age. In most organizations created on or after October 31, 2026 (Pacific Time), memory starts on for each member, unless that member turned it off before with the same account. In older organizations, it is off for each member until they turn it on.